The cleanup script of a film-festival scheduling assistant removes most of last year's runtime setups but cannot remove one. A few programmers at the festival still have runs that point to it.

This is a rule of Claude Managed Agents (beta). An environment, the configured setup that a session is given through its ID, can be deleted only if no sessions reference it. The Anthropic Java SDK offers a second operation for a setup that is still referenced: archiving. An archived environment becomes read-only, and its existing sessions continue.

```java
// Read-only from now on; existing sessions continue
client.beta().environments().archive(environment.id());

// Works only if no sessions reference the environment
client.beta().environments().delete(environment.id());
```

For the festival, `archive` is the call that retires the referenced environment without interrupting the programmers' work. The script keeps `delete` for environments that no session refers to.